Claude Science, Anthropic's research app, drafts each task as a step-by-step plan and waits for approval before executing it. The plan stays visible as a checklist and can be edited or scoped down while work runs. Whenever an agent needs to reach a new website, open a folder, or run code, the same approval card appears, offering to allow the action once, for this project, or always. Every decision can be reviewed or revoked from a single permissions screen.